An old product-description generator for a furniture shop builds each prompt by gluing turn markers around the user's text into one long string. It has run untouched for a long time, and it stops working once the `anthropic` Python SDK is upgraded from 0.x to 1.x.

The script imports the constants `HUMAN_PROMPT` and `AI_PROMPT` and sends the assembled string through `completions.create`. All three break on 1.x, a release that removed long-deprecated surface. The fix is to port these calls to the Messages API, so the developer searches the project for the three names and rewrites each call site.

Porting also means choosing a model for the new Messages calls. That choice belongs to the shop's developer, so anyone doing the upgrade on their behalf should state which model was picked and let the owner confirm it.